**Brand audit in Claude Cowork: what do I give it, and what do I get back?**

You provide two inputs by pointing Claude at your assets folder and at your brand guidelines. The output is a categorized list of violations, with a confidence rating on each one.

In Claude Cowork, Claude Opus 5.5 can read a large folder of image exports at high resolution, and the problems it can spot include off-brand colors, outdated logos, and missing legal copy. As with other Cowork tasks, you brief Claude, step away, and return to review. The categories and the per-item confidence ratings are there to read as you go through the list.